**Q: I'm filling out the LTI key form in Canvas for Claude for Education. It wants a Key Name, a Title and a Description. Do the name and title need to be different from each other?**

No, they are the same. For the Claude LTI Developer Key in Canvas LMS, enter these values:

- **Key Name:** Claude LTI
- **Title:** Claude LTI
- **Description:** a short description of the LTI 1.3 app, in your own words

Only the Description is left to you. You reach this form as a Canvas administrator through Admin -> Developer Keys, then "+ Developer Key" and "+ LTI Key." The Claude LTI is the integration that connects Canvas to Claude for Education.